**Q: What is RingCentral Phone on the Claude marketplace?**

RingCentral Phone is a listing in the plugins section of the Claude marketplace, found at claude.com/marketplace/plugins/ringcentral-phone. Its tagline is "Calls, SMS, and voicemail", which names three of the kinds of communication it covers. The listing's stated purpose is to help users manage their personal RingCentral communications directly from Claude, so that calls, texts and voicemails on a user's own RingCentral account can be handled from inside a conversation with Claude. The page carries an "Add to Claude" link, and the listing describes the plugin as a beta.